**Q: If I start my agent's container with `--network none`, how does it reach anything? And once a proxy is in place, is data leakage solved?**

Under `--network none`, both DNS lookups and direct connections to other hosts fail inside the container. To give a Claude Code or Agent SDK agent a way out, run a proxy on the host and mount the proxy's Unix socket:

```bash
docker run \
  --network none \
  -v /var/run/proxy.sock:/var/run/proxy.sock:ro \
  agent-image
```

You can configure that proxy to enforce a domain allowlist, inject credentials, and log all traffic. Leakage isn't fully solved, because the agent can send data to any domain the allowlist contains. Limit the list to the domains the agent needs.